**Troubleshooting: three surprises after switching a chat backend to Claude Fable 5 or Claude Mythos 5**

Anthropic launched Claude Fable 5 (`claude-fable-5`) on June 9, 2026 as its most capable model open to all customers at the time. Claude Mythos 5 (`claude-mythos-5`) launched beside it for Project Glasswing participants. Each came with a default 1M token context window, 128k max output tokens, and adaptive thinking that is always on. The entries below apply to both models.

**Requests fail with a 400 error.** Look for a manual extended thinking budget, which has the form `thinking: {type: "enabled", budget_tokens: N}`, or for an assistant prefill, meaning text supplied as the start of Claude's reply. Either one returns a 400 error on these models. Remove `thinking: {"type": "disabled"}` too, because it is not supported. Adaptive thinking is the only mode.

**The reasoning panel shows nothing readable.** The `thinking.display` setting defaults to `"omitted"`, as it does on Claude Opus 4.8, Claude Opus 4.7, and Claude Mythos Preview. Set `display: "summarized"` to get readable summaries. No setting returns the raw chain of thought. In a multi-turn conversation on the same model, send the thinking blocks back unchanged.

**Identical prompts count as more tokens.** Both models use the tokenizer that arrived with Claude Opus 4.7. Against models older than Claude Opus 4.7, expect roughly 30% more tokens, with the exact figure depending on content and workload shape. Measure by calling the token counting API with `model: "claude-fable-5"`.

One availability condition applied to Claude Fable 5 at launch: it required 30-day data retention and was not available under zero data retention.